**Different tools per phase, same reasoning**

A coding agent on Claude Fable 5.1 might want read tools while planning and write tools afterward. Swapping plain tools in and out of the list would fail the Claude API's prefix check, which compares the content ahead of each `thinking` block, and would invalidate the reasoning minted so far. Two approaches avoid that. The first leaves every tool's text untouched until the conversation ends and adds or withdraws tools by reference. The second appends the new definition as a `tool_addition`, which requires the `inline-tools-2026-09-15` beta.